A brand protection manager at a clothing company has the IP Counsel plugin (`ip-legal`) from Anthropic's anthropics/claude-for-legal repository installed. She wants to screen a proposed product name but isn't sure how to start or how much to type.

The trademark first-pass skill is invoked as `/ip-legal:clearance`, and it can be started in two ways. If she already has the details, she describes the proposed mark, the goods or services and the jurisdictions in quotes:

```
/ip-legal:clearance "APEXLEAF for an outdoor apparel line, planned launch US + EU"
```

If she would rather be prompted, she gives the command with no argument:

```
/ip-legal:clearance
```

In that case the skill asks her for the mark, the goods, the classes and the jurisdictions. Either route leads to a triage for attorney review, not a clearance opinion.